**`BetaManagedAgentsCredentialNetworkingParams`**

`BetaManagedAgentsCredentialNetworkingParams` is a union type for Managed Agents vault credentials in the beta Claude API, so a value of this type takes one of two forms. One form is `BetaManagedAgentsUnrestrictedCredentialNetworkingParams`, and the other is `BetaManagedAgentsLimitedCredentialNetworkingParams`. The two member names differ only in the words Unrestricted and Limited.

```
BetaManagedAgentsCredentialNetworkingParams = BetaManagedAgentsUnrestrictedCredentialNetworkingParams or BetaManagedAgentsLimitedCredentialNetworkingParams
```